**Q: What is the agent in riv2025-long-horizon-coding-agent-demo supposed to do when it keeps going in circles on a bug?**

It follows the 15-Minute Rule, Step 6 of the Debugging Guide in Anthropic's archived demo repository. After 15 minutes stuck, the agent does three things. The first is a Think tool checkpoint, a written reconsideration:

```
[Think]: "I've tried X, Y, Z. Let me reconsider:
- Assumptions I'm making?
- What haven't I checked?
- Can I simplify the problem?
- Should I try a different approach?"
```

The second is a git checkpoint that saves the work in progress:

```bash
git add .
git commit -m "WIP: Debugging [issue]"
```

The third is considering an alternative approach: implementing the feature differently, finding a simpler solution, or working around the issue temporarily.